**Calling Delete project document with curl**

The Delete project document endpoint in the Claude API's Compliance API can be called from a shell with curl:

```bash
curl https://api.anthropic.com/v1/compliance/apps/projects/documents/$DOCUMENT_ID \
    -X DELETE \
    -H 'anthropic-version: 2026-10-21' \
    -H "Authorization: Bearer $ANTHROPIC_COMPLIANCE_API_KEY"
```

Here `$DOCUMENT_ID` holds the document's tagged ID, for example `claude_proj_doc_abc123`, and `$ANTHROPIC_COMPLIANCE_API_KEY` holds the compliance API key. The `-X DELETE` flag sets the HTTP method. Running the command hard-deletes the project document permanently.